**Working curl for listing memory stores on Bedrock?**

This calls the beta List Memory Stores (Amazon Bedrock) endpoint of the Claude API:

```bash
curl https://bedrock.$AWS_REGION.amazonaws.com/anthropic/v1/memory_stores \
    -H 'anthropic-version: 2026-10-21' \
    -H 'anthropic-beta: managed-agents-2026-04-01' \
    --aws-sigv4 "aws:amz:$AWS_REGION:bedrock" \
    --user "$AWS_ACCESS_KEY_ID:$AWS_SECRET_ACCESS_KEY" \
    -H "x-amz-security-token: $AWS_SESSION_TOKEN"
```

Set four environment variables first: `AWS_REGION`, `AWS_ACCESS_KEY_ID`, `AWS_SECRET_ACCESS_KEY` and `AWS_SESSION_TOKEN`. The `--aws-sigv4` and `--user` options make curl sign the request with AWS SigV4, and the last header passes the session token. A successful call returns status 200 with a JSON body that has a `data` array of memory stores, newest first, and a `next_page` cursor.